**The four versions of Claude's text editor tool**

Claude's text editor tool, an Anthropic-defined tool for working with text files, has a change log of four dated versions. Each version is identified by a string such as `text_editor_20250728`.

The first, `text_editor_20241022`, shipped on October 22, 2024 together with Claude Sonnet 3.5, a model that has since been retired. It supported viewing, creating and editing files through five commands: `view`, `create`, `str_replace`, `insert` and `undo_edit`.

Next came `text_editor_20250124`, tuned for Claude Sonnet 3.7. It could do exactly what `text_editor_20241022` could. The date in its identifier differs from the date of its change log entry, March 13, 2025, which records when the tool first received standalone documentation.

The third version, `text_editor_20250429`, is the release for Claude 4 and dates from April 29, 2025. It dropped `undo_edit` and retained every other capability, leaving `view`, `create`, `str_replace` and `insert`. The tool was also renamed at this point so that its name reflects an architecture based on `str_replace`.

On July 28, 2025, `text_editor_20250728` followed. It corrects some issues and adds `max_characters`, an optional parameter that controls truncation when large files are viewed. In all other respects it matches `text_editor_20250429`, which means that `undo_edit` is absent from it too.

Across this history, two capability changes stand out. One command, `undo_edit`, left in April 2025, and one parameter, `max_characters`, arrived in July 2025.